**Q: No API key on our Azure hosts. How does `anthropic.Anthropic()` in Python get credentials, then?**

Through Workload Identity Federation, by way of the `credentials` argument. Here `fetch_entra_token` is your function that returns the managed identity's Microsoft Entra token as a string:

```python
import os
import anthropic
from anthropic import WorkloadIdentityCredentials

client = anthropic.Anthropic(
    credentials=WorkloadIdentityCredentials(
        identity_token_provider=fetch_entra_token,
        federation_rule_id=os.environ["ANTHROPIC_FEDERATION_RULE_ID"],
        organization_id=os.environ["ANTHROPIC_ORGANIZATION_ID"],
        service_account_id=os.environ["ANTHROPIC_SERVICE_ACCOUNT_ID"],
        workspace_id=os.environ.get("ANTHROPIC_WORKSPACE_ID"),
    ),
)

message = client.messages.create(
    model="claude-opus-5-6",
    max_tokens=1024,
    messages=[{"role": "user", "content": "Hello from Azure"}],
)
print(next(block.text for block in message.content if block.type == "text"))
```

The rule, organization and service account IDs are read with `os.environ[...]`, while the workspace ID alone uses `os.environ.get(...)`. The last line prints the first text block of the reply from `claude-opus-5-6`. The SDK takes care of exchanging the Entra token and refreshing the Anthropic access token.